# What Claude may do on a member's behalf, as the Compliance API reports it

Some of an organization's settings determine which actions Claude can take for a member and where it is available. The Compliance API lists their enforced values as booleans in the response to `GET /v1/compliance/organizations/{organization_id}/settings`.

Browser work starts with access. Claude can open websites in the built-in browser of the Claude desktop app when `built_in_browser_enabled` is true, and members can use Claude in Chrome when `claude_in_chrome_enabled` is true. Importing cookies and site data from other browsers into the built-in browser is reported by `built_in_browser_data_import_enabled`. Two more flags cover checkpoints that Claude meets while working in a browser: `browser_captcha_attempts_enabled` for trying to solve CAPTCHAs and other human verification challenges, and `browser_sign_in_code_lookup_enabled` for finding and using one-time sign-in codes.

In the standalone Claude Science desktop app, auto mode has Claude approve its own actions, and `claude_science_auto_mode_enabled` reports whether members can use that mode.

Skills and plugins have a check at upload time. `claude_ai_skill_plugins_scanning_enabled` reports whether they are scanned for security concerns when uploaded, with one gap: a member whose custom role does not include scanning has their own uploads left unscanned.

Two flags only report availability. `claude_academy_inference_enabled` ("Claude in Academy") says whether members can use Claude in Claude Academy, and `claude_for_apple_watch_enabled` says whether they can use Claude for Apple Watch.